**What to verify after sending a delete request**

Getting a response back from a Claude Enterprise Compliance API delete isn't the point at which to mark the item as removed. A successful delete, which is permanent, replies with a short JSON envelope holding an `id` and a discriminator in `type`, and that discriminator is what the calling code should read first. When the target was a claude.ai chat, the body has the form `{"id": "claude_chat_...", "type": "claude_chat_deleted"}`, so the value to look for from Delete chat is `claude_chat_deleted`.